An esports statistics site has a developer whose shell holds an API key, an auth token and a profile name at once. She needs to predict which one the Anthropic CLI (`ant`) sends to the Claude API.

The CLI takes the first match. The top four positions are:

1. `ANTHROPIC_API_KEY` or `--api-key-stdin`
2. `ANTHROPIC_AUTH_TOKEN` or `--auth-token-stdin`
3. The profile (saved settings and tokens from `ant auth login`) named by `--profile` or `ANTHROPIC_PROFILE`
4. Workload Identity Federation environment variables

Her API key wins, with one exception. From `ant` 2.17.0, the `--profile <name>` flag makes a request ignore `ANTHROPIC_API_KEY` and `ANTHROPIC_AUTH_TOKEN`. Naming the profile through `ANTHROPIC_PROFILE` does not, and the two variables still come first. Running `ant auth status` shows which credential source and profile won.